A new base URL, a new SigV4 service name, new model IDs and one added header, `anthropic-workspace-id`, make up the list of request changes for one group of teams moving to Claude Platform on AWS. These teams have no request bodies to reshape, because they already send the Messages API format, and their streams are already SSE (server-sent events). The group in question runs Claude in Amazon Bedrock through `bedrock-mantle`. Teams on the InvokeModel or Converse API (`bedrock-runtime`) have payloads to rewrite as well.